Users of a travel-planning assistant stare at a spinner while Claude checks flights, hotels and trains one after another. The developer wants Claude to weigh each result before the next lookup and wants the screen to show signs of life.

Three thinking features on Claude Platform apply. Interleaved thinking lets Claude think between tool calls, about each result, before it acts, so a sold-out flight can inform the hotel search. Progress updates are short notes that Claude writes between tool calls; they come back as text while the reasoning stays hidden, so the app can display them in the chat. Thinking titles are short status lines, streamed while Claude thinks, that say what it is working on. They can replace the spinner during the thinking itself.